To test a new lockdown, a QA lead opens Claude Code, switches to the `!` shell-mode prompt where a person types shell commands directly, and writes a file to a folder that the sandbox should block. The write succeeds, and he concludes that the configuration is broken.

The test checks the wrong thing. In most Claude Code sessions, commands typed at the `!` shell-mode prompt run outside the sandbox, and that is so whether `sandbox.allowUnsandboxedCommands` is `true` or `false`. The setting concerns Claude's own commands: it decides whether Claude can retry one outside the sandbox with the `dangerouslyDisableSandbox` parameter. With `false` in effect and the sandbox running, commands that Claude runs are sandboxed unless they match a `sandbox.excludedCommands` entry. A more telling test is to ask Claude to perform the write, instead of typing it after `!`.